**Worked example: two captures, two endings**

Two teams test Claude API agents on Claude Fable 5.2, a model with preserved thinking. The `signature` on each `thinking` block records the `system` prompt, the `tools` and the messages before it. An edit to an earlier turn invalidates the reasoning that follows. Both teams replay a slice of captured conversations. The figures are illustrative.

Each team starts with a baseline of three numbers: the share of conversations with a break, the first-break turn (as a median and a range), and replayed-thinking coverage, meaning how much of the slice sent thinking back.

**Team A.** A break appears in 40% of conversations, the first-break turn has median 5 and range 2 to 11, and thinking is replayed on most turns. The team finds two causes. One is a system prompt that is re-rendered between requests, and the other is old tool results trimmed later. Each becomes a row in a table with these columns:

`Pattern | Site (file:line) | Traffic class | Deliberate? | Conversations affected | First-break turn | Reasoning lost (turns)`

The rows are ranked by reasoning lost, so whichever cause costs more turns of thinking goes on top. One proposed fix affects behavior and no eval exists for it, so the report closes by naming that eval prerequisite as the next step.

**Team B.** No conversation breaks, and coverage shows thinking replayed on most turns. The report closes with "no changes recommended", which is a successful outcome and is stated plainly.

The closing line has a third possible content: a measurement budget that needs approval.

Both baselines count conversations. A per-request count would overstate the damage, because one stale block fails again on every later request that replays it.